A GitHub Actions workflow whose federation rule grants `workspace:developer` can manage what lives inside its Claude API workspace, but not the organization resources that set up the team: the workspace, service account, membership, issuer, and rule. Those are applied by an admin who has run `ant auth login --profile admin --scope org:admin`, using the Anthropic Terraform provider's default block. Unless the configuration additionally manages Managed Agents resources in a workspace that already exists, it has no need for an aliased provider block.